**Q: I used `/claude-api hillclimb` to raise quality on my Claude app. Now the bill and the response times bother me. What comes next?**

Two follow-up workflows cover this: `/claude-api cost-optimize` for spend and `/claude-api latency-optimize` for time. They are the next step when the hill-climb's goal was neither cost nor latency and either one still matters, which matches your case. The final hill-climb report should name the relevant one.

Their starting point differs from the loop you just ran. A hill-climb works from the eval's failures. These workflows begin from where the money or the time goes. Your eval still has a job in both: it's used to check that quality holds.